A summer-camp network runs a PHP parent portal, a Ruby newsletter job and a TypeScript staff app. All three occasionally need one Claude API call made with a particular camp's key in place of the shared one.

The SDKs for API version `2026-10-21` send keys as `Authorization: Bearer <key>`, so that is the header to override on the single request.

PHP:

```php
'extraHeaders' => ['Authorization' => "Bearer {$otherKey}"]
```

Ruby, using `"authorization"` and not `"x-api-key"`:

```ruby
extra_headers: {"authorization" => "Bearer #{other_key}"}
```

TypeScript, in the request's options:

```typescript
headers: { Authorization: `Bearer ${otherKey}` }
```

In PHP and TypeScript, the old habit of setting `X-Api-Key` on a request no longer replaces the client's key, and both keys go out.